**Q: Where does the Zoom plugin get its list of Whiteboard MCP tools? Is it from a real server response?**

Yes. The Zoom plugin, a partner-built Claude plugin in Anthropic's knowledge-work-plugins GitHub repository, presents its Zoom Whiteboard MCP tool catalog as the current `tools/list` result, meaning the server's own listing of its tools. That result comes from this endpoint:

```
https://mcp-us.zoom.us/mcp/whiteboard/streamable
```

The catalog appears in the plugin's file `partner-built/zoom-plugin/skills/zoom-mcp/whiteboard/references/tools.md`. For each tool, it gives the name, the purpose, and how far the plugin's Whiteboard MCP guide covers it.